**If our Inference hooks endpoint never answers, does the request go through or get stopped? And how can I check which way we're set?**

Call the Compliance API's `GET /v1/compliance/organizations/{organization_id}/settings` and find the `inference_hooks_configuration` setting, which describes how Inference hooks inspect your organization's prompts by asking your endpoint for verdicts. Its `fail_mode` field covers requests that receive no verdict: `fail_open` lets them through, and `fail_closed` blocks them.

Read `shadow_mode` before drawing a conclusion. When it is true, verdicts are just recorded and no request is blocked, even under `fail_closed`. The setting appears only while `inference_hooks_enabled` is true and an endpoint has been saved; if it is absent, no prompt is inspected.